**Forward slashes in Agent Skill paths**

The forward slash is the path separator to use in an Agent Skill: write `reference/guide.md`, not `reference\guide.md`. Paths matter because Claude navigates a Skill's directory like a filesystem. Unix-style paths work across all platforms, while Windows-style paths cause errors on Unix systems, so the rule holds even for authors working on Windows. Authors should also test with real requests to verify that Claude can navigate the directory structure.